**Q: I thought Claude for PowerPoint was just a "generate a deck from a prompt" tool. What else do people actually use it for?**

Generating a full presentation is only one of its uses. Building a board deck from scratch is a typical job for Claude for PowerPoint, but the add-in also works on decks that already exist. You can have it add a section to a client deliverable, or convert a text-heavy draft into something visual. It also helps with reviewing a deck before a meeting, since Claude can read the presentation, summarize its argument and answer targeted questions about the content.